**Decision guide: XML agent or ReAct agent for a Claude RAG agent in LangChain (Python)**

A retrieval-augmented generation (RAG) agent looks up knowledge with a search tool before it answers, so it needs a format for writing tool calls. The Claude Cookbook tutorial "Claude RAG agents with LangChain v1", published March 14, 2024 and pinned to langchain 0.1.11 and langchain-anthropic 0.1.4, chooses LangChain's XML agent for this job. Its example model is `claude-opus-5-5`.

*Why the XML agent.* The tutorial describes this agent type as built primarily to support Anthropic models. Those models, it says, have been trained to use XML tags, and they write a tool call in this shape:

```
<tool>{tool name}</tool>
<tool_input>{tool input}</tool_input>
```

*Why not ReAct.* Typical ReAct agents produce a very different format, which the tutorial describes as not as well supported by Anthropic models.

*What the choice requires.* An XML agent is created from three ingredients: a prompt, an LLM and a list of tools. The prompt does not have to be written by hand, because LangChain hub hosts a prebuilt one for conversational XML agents:

```python
from langchain import hub

prompt = hub.pull("hwchase17/xml-agent-convo")
```

*What the prompt teaches the model.* The `hwchase17/xml-agent-convo` text uses XML throughout its explanation of tool use. The model names a tool inside `<tool></tool>` and gives its argument inside `<tool_input></tool_input>`. The result comes back wrapped in `<observation></observation>`. When the model is done, its reply goes between `<final_answer></final_answer>` tags. The prompt illustrates this with a tool called `search`, the input `weather in SF`, the observation `64 degrees`, and the final answer `The weather in SF is 64 degrees`.